**Q: I'm new to the Claude API and heard you can pre-load the cache before someone asks anything. How would I know whether my app is a good candidate for that?**

Check what your app knows and when. The pattern is called speculative prompt caching, and it fits when the large context a user will ask about is available before the question is. In that case you can send the context to be cached while the person types, which cuts the time to the first token of the answer.

The Claude Cookbook example (May 15, 2025) uses SQLite's b-tree implementation, the files `btree.h` and `btree.c`, about 150k tokens. Both files are downloaded up front, and the question ("What is the purpose of the BtShared structure?") comes afterward.